In Anthropic's Claude for Financial Advisors plugin, the portfolio-rebalance-review skill forbids fabricating holdings, tax lots or cost basis. The skill draws client data from connected third-party systems, such as a portfolio platform and a custodian. When one of those connected sources doesn't confirm a figure, the instructions tell Claude to say so and "never fill the gap with an invented number."